A project manager has to lay out milestones for moving a product to a new programming language and needs the order of work. The Claude Code Migration Kit defines six steps:

1. Create the map and the rules.
2. Stress-test the rules.
3. Translate everything.
4. Compile.
5. Run it.
6. Match behavior.

He asks why running the program is separate from matching behavior. Step 5 is hello world and then smoke tests, which the kit describes as the cheap end-to-end proof before the expensive one. Step 6 is where the team burns down the inherited test suite or builds a parity referee against the old code. The existing test suite is that step's artifact, and `prompts/06-post-parity.md` is used after the gate.